Beekeepers upload hive-sensor readings to an analytics app, where Claude writes cleaned tables to disk before plotting them. On long runs the turn is interrupted, and once the app resends the conversation, the tables no longer exist.

The app uses the Claude API's code execution tool, which runs code in a sandboxed container. The interruption is `stop_reason: "pause_turn"`, returned when the server-side loop reaches its iteration limit. The resumed request named no container, so it ran in a new one, and the files written before the pause were gone.

In a manual loop, as soon as a response carries a `container`, store its ID and send the most recently received one on every later request. In Python:

```python
if response.container:
    container_id = response.container.id
messages.append({"role": "assistant", "content": response.content})
response = client.messages.create(
    model="claude-opus-5-6", max_tokens=16000, messages=messages, tools=tools,
    container=container_id,
)
```